A bookkeeper at a crypto payments startup has been handed a rule meant to bundle thousands of small blockchain movements in the ledger. Before anyone creates it, she wants to know whether it catches anything and whether it collides with other rules.

The tres-rollup-review skill, part of the TRES Finance plugin for Claude Code, answers that question. It takes a fully specified rollup rule and computes exactly which sub-transactions the rule will claim, with every one of its filters applied. It then flags genuine problems: zero matches, overlap and config mistakes.

The skill only measures impact and flags issues. It never executes mutations, so her ledger is not changed by the review. It also does not design or propose new rollups. If she needed a rule drafted from scratch, that work belongs to the tres-rollup-rules skill in the same plugin.